An architecture firm's staff already draft specifications with Claude Opus 5.6 under legacy zero data retention (Legacy ZDR), after its Anthropic account team confirmed eligibility. Nothing extra was signed. Now the firm plans a second product, which the account team describes as a promptable offering, and the developer assumes the same confirmation is enough.

It isn't. A promptable offering that uses Claude Opus 5.6 under Legacy ZDR requires accepting the Platform Zero Data Retention terms first, unless terms the firm already signed cover the model.

The staff tool needed less because of its category. For organizations with an account team, and for those using Claude through a cloud provider, internal use and non-promptable offerings need no additional terms with Anthropic once the Anthropic account team confirms eligibility. Requests that use Enterprise Frontier Safeguards and apps that use App Attest fall outside these rules.